`AnalyticsOfficeMetrics` and `AnalyticsOfficeProductMetrics` are two objects in the Claude organization Analytics API that describe Office Agent activity. Both concern a single user on a given day. `AnalyticsOfficeMetrics` gives that user's Office Agent activity metrics broken out by Office product. `AnalyticsOfficeProductMetrics` is narrower in scope and gives the metrics within one Office product.